# Issue triage: four "bugs" in Java refusal fallback closed as expected behavior

All four reports concern a service on the Claude Java SDK that uses `BetaRefusalFallbackInterceptor`, the beta component that retries refused messages on fallback models. The service creates its state with `BetaFallbackState.create()` and supplies it via `RequestOptions.builder().fallbackState(state)`.

**Report A: "Our logging layer records one request, but a fallback clearly happened."**
The logger was registered ahead of the fallback component. Retries travel only through middleware registered after it. Move the logger later, and keep the fallback component registered on the client so that it gets the request before any cloud platform's client rewrites it.

**Report B: "The first request returned an error and nothing was retried."**
Only refusals trigger a retry. An error on the initial request is returned in the usual way. Calls other than beta-namespace Create a Message, which is handled with or without streaming, are passed along untouched.

**Report C: "A non-streaming refusal had no credit token, yet it was retried."**
Without streaming, all refusals are retried, token or no token. When a token exists, it's sent with `mode: "best_effort"`, so a failing token doesn't bring down the retry.

**Report D: "The first fallback entry errored and the second never ran."**
In Java, an error from a non-streaming retry is raised to the caller. Python and TypeScript behave the same way. Catch the error where the call is made.